**Secrets are left out, metadata is retained**

For organizations using a self-hosted Agent Proxy with Claude Tag or claude.ai/code sessions, Anthropic holds descriptive details while leaving out the secret values. A saved credential's allowed hosts, type, creator, and last use are among the details copied into its analytics systems, minus the secret. Revoking a key or token produces a record that has no set expiry. Labels, creators, and dates remain on file until the organization is deleted for each Agent Proxy key, though the key itself is not kept.